**`Anthropic::FoundryClient`**

`Anthropic::FoundryClient` is the client class in the Anthropic Ruby SDK that talks to Claude in Microsoft Foundry. Its interface matches that of `Anthropic::Client`, so calls such as `messages.create` are written the same way. There are two exceptions: the Models API and the Message Batches API are left out, because Foundry does not serve them.

```ruby
anthropic = Anthropic::FoundryClient.new(
  resource: "example-resource",
  api_key: "my-foundry-api-key"
)

anthropic.messages.create(
  model: "claude-sonnet-5-6", # the name of your deployment
  max_tokens: 1024,
  messages: [{role: "user", content: "Hello, Claude"}]
)
```